# How to page through Claude Managed Agents sessions in Python

Claude Managed Agents (beta) lists sessions at `GET /v1/sessions`, and the results arrive in pages. A cursor is an opaque value from one response that selects a neighboring page in the next request.

1. Choose a page size with `limit`.
2. Choose a direction with `order`, which sorts by creation time. The values are `asc` and `desc`. The default, `desc`, puts the newest sessions first.
3. Pass the response's `next_page` as `page` to advance. It is `null` once no results remain.
4. Pass `prev_page` as `page` to step back. It is `null` on the first page.

In the Python SDK, the sessions are in the page's `.data`, and a null cursor appears as `None`:

```python
first_page = client.beta.sessions.list(limit=1, agent_id=agent.id)
print(f"next_page: {first_page.next_page}")

second_page = client.beta.sessions.list(
    limit=1, agent_id=agent.id, page=first_page.next_page
)
for listed_session in second_page.data:
    print(f"{listed_session.id}: {listed_session.status}")

previous_page = client.beta.sessions.list(
    limit=1, agent_id=agent.id, page=second_page.prev_page
)
```

Code that only moves forward can iterate over the page object directly.

Keep `order` the same while you follow cursors. Each cursor encodes the `order` of the request that produced it, so pairing it with a different one returns a 400 error. The same error occurs if you change a `created_at` filter so that it excludes the cursor's position. All other query parameters, including `limit` and the remaining filters, may differ from one request to the next.